The Post-hoc Analyzer agent in the skill-creator plugin, which explains why one skill won a blind comparison, writes its analysis as a JSON file. The file has six top-level keys:

- `comparison_summary`
- `winner_strengths`
- `loser_weaknesses`
- `instruction_following`
- `improvement_suggestions`
- `transcript_insights`

The agent saves this structured analysis to the location given in its `output_path` parameter.